**Q: We ship two products on Claude Sonnet 5.5, a support chat widget and a coding agent. Can they share one effort setting?**

They have different starting points. Effort controls how much the model thinks, and `high` is the default on the Claude API. It is the level to begin with unless a workload is agentic or latency-sensitive, and both of yours fall under those exceptions.

* **Chat widget:** begin at `medium` or `low`. Higher effort makes users wait longer before the reply starts, and the same holds for other latency-sensitive work.
* **Coding agent:** begin at `medium` for well-specified tasks and move to `high` for harder or longer ones. The same advice covers multistep tool use.

Raise effort in either product if quality needs it.